The Claude Code self-hosted Agent Proxy (public beta) may reach every outbound destination that you don't block, and you should block internal ranges that sessions don't need. If you use an outbound allowlist, keep these paths:

* every host and port your sessions call, including Anthropic hosts allowed by default
* DNS and the machine's OS update mirrors
* `claude.ai` and `downloads.claude.ai`
* any cloud services the proxy uses
* the Anthropic API on port 443